**ICD-10-CM and ICD-10-PCS in Claude's ICD-10 connector**

The ICD-10 connector, listed as "ICD-10 Codes", gives Claude access to the 2026 edition of two medical code sets used in the United States. Healthcare organizations use it to search, validate and explore the coding hierarchies required for HIPAA-compliant billing and clinical documentation. The integration relies on Claude's ability to use remote connectors.

ICD-10 stands for International Classification of Diseases, 10th Revision, and is based on the World Health Organization (WHO) classification system. The two US code sets divide the work between them:

- **ICD-10-CM (Clinical Modification)** documents diagnoses. WHO authorized it, and the CDC's National Center for Health Statistics (NCHS) developed it. Its codes have 3 to 7 alphanumeric characters.
- **ICD-10-PCS (Procedure Coding System)** documents inpatient procedures. CMS developed it. Its codes have exactly 7 alphanumeric characters.

Both are HIPAA-mandated standards that became effective on October 1, 2015, and both are updated annually. The FY 2026 release became effective on October 1, 2025 and applies to patient encounters and discharges through September 30, 2026. It includes over 550 diagnosis code changes: 487 additions, 28 deletions and 38 revisions.

On the provider side, the connector accesses a locally stored database of the 2026 code sets as published by CMS and CDC/NCHS. That database holds the code structure (chapter, category, subcategory), short and long descriptions, and HIPAA transaction validity flags.

The validity flags matter because a code can appear in the hierarchy without being billable. Shorter category header codes such as "E11" or "E11.3" serve as organizational groupings and are not valid for billing. Only fully specified codes with maximum detail are HIPAA-compliant.